**Q: Our file-level import graph has no cycles. I suspect that still isn't enough for the Claude Code Migration Kit's dependency map. Am I right to worry?**

You are. The kit's dependency map, built with `scripts/depmap_*.py|.mjs` plus `prompts/01`, orders the migration work and finds cycles at two levels: file granularity and the target language's package granularity. It is a deterministic script, not a matter of agent judgment.

The kit's README cites Bun's port as the cautionary case. That port had a clean file graph and still hit about 16K compile errors from package-level cycles that nobody had checked. A clean file graph therefore does not rule out cycles among the target's packages.